A colleague signed in with an ordinary workspace login runs `terraform apply`, and it errors out at an `anthropic_federation_rule`. With the beta `anthropics/anthropic` provider on the Claude API, this reflects what the credential can see, and plan or destroy would stop the same way on service account or federation resources. State keeps those entries, and removing them with `terraform state rm` is a mistake because the error doesn't show they were deleted. A fresh plan settles it, proposing to create only what really is missing, once the managing provider block has a credential with `org:admin`.